**When to confirm first and when to just run a custom tool**

A client serving custom tools for a Claude Managed Agents agent should not execute every incoming call straight away. If the server wants confirmation, the order is fixed: reply with `user.tool_confirmation` carrying the event's id, execute only when that reply permits the call, then return `user.custom_tool_result` under that same id. If the server already allowed the call, skip confirmation, execute and return the result. Which path applies, ask or allow, is read from `evaluated_permission` on the `agent.custom_tool_use` event. The agent itself is created through a beta endpoint requiring `managed-agents-2026-04-01`.